After scaling a research chat to several instances, a site reliability engineer gets a report: answers arrive normally, yet the live list of searches sometimes stays blank for a whole question.

This is a known effect in the Chat SDK × Claude Managed Agents quickstart (anthropics/claude-quickstarts). The activity feed, which shows the agent's tool calls as they happen, is served from `/api/activity`, and its fan-out in `src/activity.ts` is in-process. The research turn itself runs on whichever instance handles `/api/chat`. When the host routes `/api/activity` to a different instance than the turn's `/api/chat`, the feed is empty for that turn.

The quickstart describes this as cosmetic, since the chat lane is unaffected. The engineer can tell users that the acknowledgment and the brief still arrive.